**Once I connect MagicSchool to Claude, I assume Claude can pull up my old lesson plans and my class data. Right?**

No. The MagicSchool Connector, listed as MagicSchool AI on the Claude marketplace, is designed to be import-only, which means content moves in one direction, into MagicSchool. It can save new content that you choose to send there. It cannot read, search, retrieve or export your existing MagicSchool documents, Resource Library items, chat history, student data, classroom data, connected school systems or district knowledge. An old lesson plan already sitting in your MagicSchool Resource Library stays out of the connector's reach, and so does the information about your class.